Armed with `grep` and a spreadsheet, a developer at a podcast-production startup is hunting for every line where her script-editing assistant changes past conversation turns before calling the Claude API. After a day she still doubts the list is complete.

The search matters because of preserved thinking: a `thinking` block remains valid only while the `system` prompt, `tools`, and messages preceding it are unchanged. Claude Code's bundled `claude-api` skill has a subcommand built for this job, which finds those history edits and fixes them. She opens the repository that assembles the requests and types this in Claude Code:

```text
/claude-api preserved-thinking-migration
```

The run is not free. It sends genuine Messages API requests, charged at the model's normal rates, and it does so only after telling her the cost and getting her approval.